A community skill that Luis, a regulatory analyst, installed last week has started behaving oddly. He wants it silenced while he investigates, but he is not ready to delete it.

The Legal Builder Hub plugin from Anthropic's `claude-for-legal` repository offers two commands for a skill that goes wrong after install:

```
/legal-builder-hub:disable [skill]
/legal-builder-hub:uninstall [skill]
```

The first quiets the skill without removing its files, so it can be re-enabled later. That is the one Luis needs now. The second removes the skill entirely, should he decide against keeping it.

Both commands work only on community skills installed through the hub. They refuse to touch first-party plugin skills. The detailed uninstall, disable and re-enable workflows that they use are held in `skill-manager`, a reference skill in the same plugin.